**Simplest way to print Claude's todo activity in TypeScript?**

*I just want console lines when the agent adds or updates a todo. No UI.*

With the TypeScript Claude Agent SDK, iterate `query()`, keep assistant messages, and inspect their `tool_use` blocks. The `env` entry keeps the Task tools on models that lack them by default.

```typescript
import { query } from "@anthropic-ai/claude-agent-sdk";

try {
  for await (const message of query({
    prompt: "Create a static website with a home page, an about page, and a shared stylesheet, and track progress with todos",
    options: { maxTurns: 15, permissionMode: "acceptEdits", env: { ...process.env, CLAUDE_CODE_ENABLE_TODO_TOOLS: "1" } },
  })) {
    if (message.type !== "assistant") continue;
    for (const block of message.message.content) {
      if (block.type !== "tool_use") continue;
      if (block.name === "TaskCreate") {
        const input = block.input as { subject: string };
        console.log(`+ ${input.subject}`);
      } else if (block.name === "TaskUpdate") {
        const input = block.input as { taskId?: string; id?: string; task_id?: string; status?: string };
        const taskId = input.taskId ?? input.id ?? input.task_id;
        if (taskId && input.status) console.log(`  ${taskId} -> ${input.status}`);
      }
    }
  }
} catch (error) {
  console.log(`Session ended with an error: ${error}`);
}
```

The `+` lines show only the subject, without the assigned task ID, so you can't tie an update to its create unless you capture the IDs separately.